**Applying a research trick to server logs**

Mei, a site reliability engineer, read about a web research setup in which an expensive model plans and inexpensive models read. Her own job is sifting through long logs after an outage, and she assumed the idea was only for web searches.

It carries over. In the orchestrator pattern for Claude Managed Agents (beta `managed-agents-2026-04-01`), a big model plans and small models execute, and the economics hold for any workload where a cheap model can do the token-heavy leg. Web research is one case; document review, log analysis and codebase sweeps are others.

The condition to check is whether the bulk of the job is mechanical reading that a cheap model can handle. If it is, Mei creates a worker agent on the cheap model to read the logs, and lists it in the `multiagent` block of a frontier orchestrator that plans and synthesizes.